By default, the Anthropic TypeScript SDK (`@anthropic-ai/sdk`) expects a `fetch` function to exist globally. Developers who want a different implementation have two choices. The first is to polyfill the global, shown here with the placeholder package `my-fetch`:

```typescript
import fetch from "my-fetch";

globalThis.fetch = fetch;
```

The second hands the function to the client through the constructor's `fetch` option:

```typescript
import fetch from "my-fetch";

const client = new Anthropic({ fetch });
```